The 3-statement-model skill in Anthropic's anthropics/financial-services repository lists common tab names for a template's supporting schedules. WC or Working Capital points to the Working Capital Schedule. DA, D&A, Depreciation or PP&E points to the Depreciation & Amortization Schedule. Debt or Debt Schedule points to the Debt Schedule. NOL, Tax or DTA points to the Net Operating Loss Schedule. The skill notes that not all templates include every schedule.